**Q: My understanding is that Fuel iX is strictly an internal tool for TELUS employees. Is that still the case?**

That describes its origin but not its later scope. Fuel iX, the proprietary generative AI platform built by TELUS, first gave the company's own team members a choice of AI models. According to Anthropic's customer story, its internal success led TELUS to make it available to customers as well.

The story says TELUS offers Fuel iX to businesses of all sizes, describing it as a safe, secure and flexible solution that gives access to models such as Anthropic's Claude. This external offering is presented as part of TELUS's effort to shape Canada's AI future and drive AI adoption nationwide.